**Q: I figured I'd ask Claude Code to build my authentication system and then have it add tests at the end. Is that the order Anthropic recommends?**

No, the recommended order is the reverse. For test-driven development with Claude Code, Anthropic's guide on scaling agentic coding says to start with test specifications. Instead of asking Claude Code to "build a user authentication system," you begin by having it write comprehensive tests. Those test cases should define exactly what success looks like, and the guide lists four areas for them to cover: authentication flows, edge cases, error handling and security requirements. Implementation comes after the tests exist.